**A running `tool_result` requires the wait tool**

Once the `messages` of a Claude beta Messages API request hold a `tool_result` whose `status` is `running`, one particular tool has to be present in that request. The requirement also applies when the history holds a later result for the same call. The required tool is `wait_20261101`, named `wait`, which the model calls while it has nothing to do but await a running call. Adding it only at that moment would change `tools` partway through the conversation, so developers should include it from the opening request onward.

```json
{"type": "wait_20261101", "name": "wait"}
```